An inventory of who can see Safety Case material on Claude Platform has to look past Console Admin API keys. Flagged messages are readable in some organizations by two other kinds of key, some of which span every organization under their parent organization: those holding `read:compliance_user_data` and those holding `read:org_audit`. For Safety Cases and Safety Notices themselves, the extra path is narrower. It needs the beta Safety Cases API to be available, covers the key's own organization only, requires that organization to have a parent, and comes from `read:org_audit`.